**Q: How do I make sure the HTML page I wrote for our Claude eval doesn't phone home when somebody opens it?**

Do two things. First, load nothing from the network, which rules out CDN scripts, fonts and images. Second, declare this policy in a `Content-Security-Policy` meta tag:

```html
<meta http-equiv="Content-Security-Policy"
      content="default-src 'none'; script-src 'unsafe-inline'; style-src 'unsafe-inline'; img-src data:">
```

The policy leaves room for inline scripts, inline styles and images written as `data:` URIs. A hand-written eval or hillclimb page (one you build in addition to the generated `report.html`) that follows both rules opens straight from `file://`, and the eval data it displays stays on the machine.